The Chargebee plugin's entry in the Claude marketplace gives a reason why its cross-referenced billing answers work. Chargebee, it says, holds the full commercial event chain in one linked data model. That chain covers payment events, plan changes, invoice records and cancellation reasons, which the listing describes as "all connected, all timestamped".